**Hi, first time contributing here. I found some material written by someone else that would suit Claude for Legal nicely. I figured I could just fold it into my own submission, is that okay?**

Not folded in, no. Section 7 (Third-Party Work) of the Claude for Legal Individual Contributor License Agreement v2.2 lets you submit work that is not your original creation to Anthropic, PBC, but separately from any Contribution, the agreement's term for your own original work. When you submit it, you identify the complete details of where it came from and of any license or other restriction you are personally aware of. Such restrictions include, but are not limited to, related patents, trademarks, and license agreements. You also conspicuously mark the work as "Submitted on behalf of a third-party: [named here]".